**Q: We run one organization for staff and another for the product through which we offer EFS to customers. Do the special Access Transparency rules hit both?**

Only the second. When a company offers Enterprise Frontier Safeguards (EFS, in beta) to its customers, which requires Anthropic's approval, different Access Transparency rules apply solely in the organization that carries the customers' traffic. This holds on Claude Platform, Claude Models on Google Cloud (Anthropic managed) and Claude Platform on AWS. Your staff organization stays under the standard rules, where Access Transparency, the record of Anthropic personnel access to covered data, turns on one workspace at a time and stays on. For a list of which of your organizations and workspaces have it, ask your Anthropic account team.